**Q: Since Instant Website by WeInc runs through Claude and is free to start, I figure I don't need to sign up for anything else. True?**

Not quite. Instant Website by WeInc requires a WeInc account. You can create one for free when Claude asks you to sign in. The free part of your assumption holds for the basics: making a site and putting it live on its weinc.app address costs nothing. A custom domain, meaning your own web address, needs a paid WeInc plan. The WeInc account is also where messages sent by your site's visitors are kept.